`pending` (`Pending` in Go and C#) appears in the response of `GET /v1/environments/{environment_id}/work/stats` for self-hosted Claude Managed Agents (beta). It is the number of work items that a worker has claimed but has not yet acknowledged. Because the worker helpers acknowledge every item before they process it, the value normally stays near zero. A sustained non-zero reading is worth an alert, as it points to a worker that stalled between claiming and acknowledging.